**Short inline text or an existing file: filling in a skill's `file` block**

Where a skill file's data lives decides how you declare it with the Anthropic Terraform provider. A file that already exists on disk, text or binary, is referenced by its location through `source`. Text that you'd rather type into the configuration goes in `content`. A single block takes one of them and never both, alongside the `path` that places the file in the skill. These blocks belong to the `anthropic_skill` resource.